Brackets or a dot: which one reads an argument that Claude sent to a tool? With the Claude API's beta tool runner, which executes tools automatically, the answer follows the SDK language. PHP needs brackets because the `run` closure is handed an associative array. Ruby uses a dot, since `call` gets an object with an accessor per field. Java also uses a dot, on a parsed instance of the input class given to `BetaRunnableTool.of`.

```php
run: fn (array $input): string => json_encode(['city' => $input['location']]),
```

```ruby
def call(input)
  JSON.generate({city: input.location})
end
```

```java
input -> BetaToolResultBlockParam.Content.ofString("City: " + input.location)
```